Not every Claude model lets a request skip up-front thinking. A model that doesn't accept `thinking: {type: "between_tools"}`, the setting for this, returns a 400 error, and the Claude Models API marks that model with `supported` set to `false`. Passing the check leaves other causes of rejection open, among them an effort level that the model disallows with `"between_tools"`. The entry to read in the model's `capabilities` object is `thinking.types.between_tools`.